A person recording how the organization stands on a control in claude.ai Security posture makes an attestation and picks one of three positions. If the recommended setting or practice is in place, the value is Completed, identified as `completed`. A missing control whose risk the organization accepts gets Accepted risk, or `accepted_risk`. To state simply that the control is missing, the person chooses Failed, whose identifier is `control_failed`.